Artifacts received improvements to database writes and to publishing in Claude Code 2.1.273. For database writes, an update became able to remove a single field instead of rewriting the whole document. For publishing, a publish whose connection drops after reaching claude.ai is re-sent safely, where before it could fail or create a duplicate version.